Alongside exemptions common across regulations, the compliance-check skill in Anthropic's Legal Productivity Plugin names three organization-specific considerations to check before fulfilling a data subject request. Under litigation hold, data subject to a legal hold cannot be deleted. Under regulatory retention, financial records, employment records and other categories may have mandatory retention periods. Under third-party rights, fulfilling the request might adversely affect the rights of others.